The data classification of a repository determines how tightly Claude Code should be locked down for it, because each deny rule an admin adds costs some capability. Denying `WebFetch`, for instance, removes that tool. No single lockdown suits every organization for this reason, and an example managed settings file should be customized to the local environment and treated as a place to start.